The Investment Analyst Assistant that Bridgewater Associates was building with Claude on Amazon Bedrock allows code to be edited in place, according to Aaron Linsky, the firm's CTO - AI/ML. Quoted in Anthropic's September 2023 announcement, Linsky said this lets analysts choose when to use Claude and when to make a simple change themselves. Linsky added: "This enables quicker loops and lets the Investment Analyst Assistant iterate on the updated codebase; something that many other chat-style assistants simply don't offer."